**Default mode for the `fallbacks` parameter**

The `fallbacks` parameter of the Claude API gained a default mode, which Anthropic announced in beta on July 24, 2026. A fallback model is the model on which the API retries a request that has been declined. In default mode, the API applies Anthropic's recommended fallback models according to the category of the refusal. Anthropic published the change in its changelog under the title "Let the API pick the fallback model after a refusal" and listed it under the Safeguards feature for API accounts.